**Q: In testing, our Claude insurance chatbot stated the wrong business hours once in 50 chats. That's 98 percent, so we pass, right?**

No. Business hours are general company information, which falls under response accuracy, and the target there is 100 percent. That metric checks whether the company and product information given to the customer is correct, judged against what Claude had in its context.

One other task metric shares the 100 percent target: content generation effectiveness. It measures whether Claude recognizes when to generate informational content and how relevant that content is. For an insurance bot, that means identifying when a quote is called for and getting the quote right, because this information is vital to a successful customer interaction.